User engagement that falls after the first month and efficiency gains that level off are two early warning indicators for an AI pilot. Signals like these belong with a trend analysis that answers whether the pilot, on its current trajectory, will reach its thresholds for success. The place to present both is the monthly business review, one part of the pilot review cadence suggested in Anthropic's Enterprise AI Transformation Guide.